**Q: I assumed the Bio-Research plugin's risk assessment skill would tell me to focus on my single best target to keep risk down. Is that right?**

No. One of its five mitigation strategies points the other way. The "Multiple Candidates Approach" in Anthropic's Bio-Research plugin asks whether several candidates can be tested in parallel to increase the project's likelihood of success. The skill gives three examples. A researcher testing one kinase could test a panel of 10 kinases. One building a single engineered organism could build and test a library. And one pursuing a single therapeutic target could pursue 3 related targets. The strategy is meant for high-risk assumptions, which the skill defines as those scored 4 or 5 on a scale where 5 means very unlikely.